**Lifecycle of a store's `mount_path`**

A memory store's `mount_path` is the directory where a Claude Managed Agents self-hosted worker (beta) places that store's files, such as `/mnt/memory/user-preferences`. Java and PHP spell the field `mountPath`, while C# and Go spell it `MountPath`. The directory exists only while the worker is handling the session: the worker creates it when claiming the session and removes it on finishing. The path must be vacant at claim time. If anything is there, including a directory with no contents, the worker fails the work item.